**Q: For Claude Models on Google Cloud (Anthropic managed), can Claude Desktop just use the gcloud login our developers already have, or does everyone sign in inside the app?**

The Enterprise Admin Console supports both, through the **Credential kind** field on the **Connection** page.

- **With the gcloud CLI**: choose **Cloud vendor profile** and leave **GCP credentials file path** empty. The app then uses each user's gcloud sign-in.
- **With in-app Google sign-in**: choose **Interactive sign-in** and fill in **Google OAuth client ID** and **Google OAuth client secret** from your own Desktop-app OAuth client. This option needs Claude Desktop 19.28495.1 or later, so check the version on your devices before you select it.